Priya maintains a small open-source library and spends most of her day in Claude Code. She keeps wishing she could change a few of its behaviors and add a display of her own, and she wonders whether that is possible at all.

It became possible on October 1, 2026, when Anthropic introduced mods for Claude Code. A mod is a small TypeScript function that changes how Claude Code works. Anthropic named four kinds of change that a mod can make: it can rewrite a prompt, add new UI, replace a built-in feature, or add entirely new functionality. Priya's two wishes both fit, since altering behavior and drawing a new piece of interface are each within a mod's reach. Anthropic summarized the idea as changing how Claude Code behaves and looks "with a few lines of TypeScript."